A root with a 4,096-bit RSA key fits one certificate option for an MCP tunnel in Claude Enterprise and not the other. RSA keys of at least 2,048 bits are allowed for the certificate authority (CA) under "Your own server certificate", which also accepts ECDSA. The option that rules out RSA, accepting only an ECDSA key that has no passphrase, is "Your own CA".